Marisol runs a small bakery and wants to redo the ordering screen of her phone app. A friend told her to learn Figma, but she has no budget for design software and would rather work on the screen inside a conversation with Claude.

Subframe is a plugin listed in the Claude marketplace for this kind of work. It is used to design and edit UI, meaning the screens and controls that people interact with, and it shows a design canvas in chat. The listing calls Subframe a free Figma alternative and says it covers creating or redesigning web and mobile app screens, dashboards and websites. Marisol's ordering screen counts as a redesign of a mobile app screen. She would start from the listing's "Add to Claude" link, and she needs a Subframe account to use the plugin.